One platform team maintains several Kubernetes clusters for Claude Managed Agents (CMA) sandboxes, and the clusters do not all serve the same release of the Agent Sandbox API. Their engineer would like a single configuration instead of a per-cluster lookup table.

`cma-dispatcher`, which provisions a sandbox pod for each CMA session, selects the `agents.x-k8s.io` version with `-api-version` (variable `CMA_DISPATCHER_API_VERSION`). It accepts `v1beta1`, which is the default, `v1alpha1`, or `auto`. With `auto` the dispatcher asks the cluster at start, and that value needs `-claim-mode` to be set as well:

```sh
cma-dispatcher -api-version auto -claim-mode direct
```

The choice of mode matters on older clusters. `direct` creates each Sandbox with no claim, while `sandbox_claim`, which takes one from the warm pool, is refused under `v1alpha1`.